A beekeeping journal app answers quick questions with `claude-haiku-4-5-20251001` and plans whole seasons with `claude-opus-5-5`. The developer wants hive notes to carry over between chats, and wonders whether that forces one model choice and where the notes would end up.

Claude's memory tool fits. It lets Claude create, read, update and delete files that persist across conversations, and it is available on every model through the Messages API, so both models can use it. The tool is client-side: Claude requests each file operation and the app runs it. The hive notes therefore sit in the developer's own storage, with retention under the developer's control.

For data handling, requests to `/v1/messages` with the `memory` tool are eligible for HIPAA readiness. They are also eligible for zero data retention, with restrictions that apply to Covered Models.